**A colleague told me the Enterprise Search digest can report when a sales opportunity changes stage, and covers wiki changes too. True?**

That is right, provided those tools are connected. The digest skill in Anthropic's Enterprise Search plugin has Claude gather three kinds of activity from the CRM category (placeholder ~~CRM): opportunity stage changes, new activities logged on accounts the user owns, and updated contacts or accounts.

Wiki changes come from the knowledge base category (placeholder ~~knowledge base). There the skill has Claude gather recently updated documents in relevant collections and new documents created in watched areas. Before gathering anything, Claude is told to identify which sources are connected.